**How should the backend that runs agents sign in?**

Apart from the credentials an agent uses, your own application has to authenticate to the Claude API. For a secure Claude Managed Agents (beta) deployment, keep that access to a single workspace and follow this order of preference:

1. Where you can, use a Workload Identity Federation rule enabled in one workspace only.
2. Otherwise, use an API key whose scope is one workspace.